Releases at Amara's company come quickly, and as legal operations manager she wants the automatic launch scan to run more often than once a week. She searches the agent's settings for a schedule and finds none.

In Launch Radar, the Claude Managed Agent template in anthropics/claude-for-legal, the cadence is configured in an external scheduler such as cron, Temporal, Airflow or EventBridge, not inside the agent. The horizon, meaning how far ahead the scan looks, is passed in the steering event, the input sent to direct a run.

The typical pattern is a weekly scan with a 4–6 week horizon, and the default is weekly / 6 weeks. The README notes that some launch cadences warrant daily or biweekly scans. Between scans, a single ticket can be triaged on demand when a product manager asks the product counsel, "is this a problem?"